**I want my Python MCP server available in every project in Claude Code. Most of those projects don't have the MCP SDK installed. How should the start command look?**

At user scope Claude Code runs the start command in each project you open, so write one that doesn't depend on the current folder:

```bash
claude mcp add --scope user rooms -- \
  uvx --from "mcp[cli]==2.4.0" mcp run /path/to/server.py
```

Here `uvx` puts the MCP Python SDK in a temporary environment, so the server requires nothing from the open project and alters nothing in it. `[cli]` brings in the SDK's command-line tools, and `==2.4.0` pins the version this example was tested with. Replace `/path/to/server.py` with the full path on your machine, which lets `mcp run` locate the file from any project.